A user-type integration is one of two kinds of Zoom Team Chat integration described in the Zoom plugin's Team Chat get-started guide, in Anthropic's knowledge-work-plugins repository. It is built on the Team Chat API. Its auth is `authorization_code`, which the guide labels User OAuth, and its calls go to the `/v2/chat/users/...` endpoint family. Messages that it sends appear as coming from the user. The other kind is the bot type, which uses the Chatbot API.